**Messages API requests with files and Skills after August 19, 2026**

The Messages API on the Claude API lost two beta header requirements on August 19, 2026. A request that referenced an uploaded file no longer needed `files-api-2025-04-14`, and a request that loaded Agent Skills through the `container` parameter no longer needed `skills-2025-10-02`. Agent Skills and the Skills API (`/v1/skills`) were out of beta as of that date. Requests that kept sending the Skills header continued to work unchanged.